The head of research at an investment firm is choosing tools for his team and keeps asking one thing of each candidate: who was this built for? His staff publish numbers that others act on, so a tool aimed at casual curiosity would be a poor fit.

The Kepler plugin for Claude names its audience directly. Its Claude marketplace listing says it is built for financial analysts such as buy-side analysts, equity researchers and asset managers, for all workflows where "probably right" isn't good enough. The features in the listing match that audience: answers on public company financials come with citations to SEC filings, earnings transcripts and market data, every number is traced to its source document, page and line item, and model requests produce downloadable Excel workbooks. Using it involves connecting a Kepler account.